**Renewing after a shutdown notice gets refused**

A freelance integrator, Sofia, has a timer that renews her client's callback registration. Yesterday her endpoint received a notice that access had been revoked, and today the renewal was refused. She had expected it to revive the old registration.

Her setup uses webhook mode of the MCP (Model Context Protocol) Events extension, SEP-3415 (created 2026-10-05, status Final), where `events/subscribe` registers an `https` callback URL under a TTL that the client refreshes. The notice was a signed termination envelope:

```json
{"type":"terminated","error":{"code":-32024,"message":"Forbidden","data":{"reason":"Access revoked"}}}
```

After this envelope the subscription no longer exists, so nothing remains to renew. A later refresh counts as a fresh subscribe, and it returns `Forbidden` if the cause of termination still applies. Sofia's refusal indicates that the revoked access has not been restored.